An online furniture store generates product comparison pages with Claude, routed through the LiteLLM gateway's `/chat/completions` endpoint. Short comparisons stream fine. Complicated ones time out before the first word, although the store shows only final answers and never any reasoning.

While Claude thinks, the Claude API keeps the stream open with events that carry no text, such as empty `thinking_delta` events. LiteLLM's OpenAI-format routes, `/chat/completions` among them, drop those empty events. The store's client then waits through long thinking without them and can time out, whether or not summaries are displayed.

Any one of these changes avoids the problem:

- Send requests to LiteLLM's `/v1/messages` route.
- Raise the client's timeout.
- On a LiteLLM proxy, set `sse_keepalive_ping_interval_seconds` to `15` under `litellm_settings` in its configuration file.